Sonnet and Haiku are both supported model families in Claude Managed Agents, Anthropic's beta feature for autonomous agents. On the Sonnet side there are four IDs: `claude-sonnet-5-6`, `claude-sonnet-5-5`, `claude-sonnet-5` and `claude-sonnet-4-6`. Haiku contributes two, namely `claude-haiku-5-5` and `claude-haiku-4-5-20251001`. Any of the six can be the model in an agent's definition.